A law student practicing multiple-choice bar questions can be shown why the wrong choices fail as well as why the right one holds. That is the explanation pattern set for MBE (Multistate Bar Examination) mode: the correct letter first, then the rule applied to the facts, then a note on each wrong answer saying what rule it tests and why it is wrong here, and last a single line labeled "Rule to remember." Claude is instructed to follow this pattern after every question by the `/law-student:bar-prep-questions` skill, part of the law-student plugin in the claude-for-legal repository that Anthropic publishes on GitHub.